**Q: Our organization has HIPAA compliance enabled and a signed BAA for Claude. That means Claude Science is covered too, correct?**

It isn't. Claude Science, the beta research toolset in Claude, is not HIPAA eligible, and your Business Associate Agreement (BAA) doesn't cover it. The exclusion includes the files users add and the code Claude runs on Anthropic's servers.

Two rules follow. Protected health information (PHI) must be kept out of Claude Science entirely. And access should be given only to members who don't use PHI in Claude. Where Claude Science is available, an Owner can still choose to turn it on, but that is at your organization's own risk.